**Why a Zoom command does not reach another session**

A participant in one Zoom Video SDK session cannot deliver a custom command to someone in a different session, whether the send is a broadcast or is aimed at one user. Both sender and receiver have to be in the same session for the message to travel. The Zoom plugin's Linux example describes this property with the term "session-scoped" and applies it to the Video SDK command channel, the feature behind `sendCommand`.